Novelists draft chapters with a co-writing app over sessions that run for hours on the Claude API. To keep the history manageable, the developer wrote code that drops the oldest turns, and early plot decisions vanish along with them.

Compaction is the platform's alternative. It replaces older turns with a summary that the model writes on the server. Writing that summary is itself a generation and takes time, so the main latency question is which turn waits for it; the aim is to keep it off the user's path.

Compaction also changes what the model sees, since a summary stands in for the original turns. The developer should check recall on an eval, for instance whether a character's backstory from the first hour survives. If requests use a message thread (`thread`), its compatibility with compaction needs checking first.